**An outdated instruction is superseded, never erased**

Ten turns ago an application told Claude that plan mode was off, and now plan mode is on again. Removing or rewriting the old instruction would invalidate all preserved thinking that came after it, so on a Claude model with preserved thinking the old text is left alone. The change is announced in a new `role: "system"` message, provided the model accepts system messages. Such messages are reserved for moments when something is actually different, and each one remains in the Claude API conversation from then on.